**Worked Example: Reading a CodeRabbit Review**

Suppose a developer has edited several functions in a project that has a CLAUDE.md file and written coding guidelines. The CodeRabbit plugin for Claude Code is in place, with the CodeRabbit CLI installed and authenticated.

*The request.* The developer types "What's wrong with my changes?" into Claude Code. A plain-language question like this is one way to ask the plugin for a review. "Review my code" and "Check for security issues" are other examples, and the command form is:

```
/coderabbit:review
```

*The project's rules.* No step is needed to supply the team's conventions, because the CodeRabbit plugin incorporates CLAUDE.md and the project coding guidelines into its reviews automatically.

*The results.* The review is organized by severity level, in three groups:

- **Critical findings** hold security issues and bugs. If the edits introduced a bug that the review caught, this is the group it belongs to.
- **Suggestions** hold code improvements.
- **Positive feedback** notes the strengths of the code.

The developer reads the Critical findings first, then considers the Suggestions, and finally looks at the Positive feedback to see what the review judged to be strong.

*The fixes.* The plugin is able to apply recommended fixes automatically, on one condition: code generation instructions must be available. Where they are, the developer in this example can have the recommended fix applied by the plugin instead of writing it out.